# Worked example: reading the trace of a first session with the memory tool

This example walks through Session 1 of the Python memory demo in the Claude Cookbook's context engineering notebook (March 20, 2026). The agent had the Claude API's client-side memory tool, `memory_20250818`, which stores notes as files under `/memories`. Its task was to compare C. elegans, mouse, killifish and yeast as models for aging research. In the trace, `ctx` is the context size in tokens.

**Turn 1 (ctx 1,941).** The agent called `view /memories` ahead of any search or file read. The API auto-injects a system prompt for this tool with the protocol "always view your memory directory before doing anything else", and the run matched it.

**Turns 2 to 4.** The agent searched for relevant files.

**Turn 5 (ctx 3,296).** It read four review documents, each around 27,000 tokens.

**Turn 6 (ctx 168,218).** With the reviews in context, it used the memory `create` command to write one Markdown file, `/memories/aging_model_organisms_comparison.md`, of about 2,999 tokens. The file began like this:

```
# Comparative Notes: Four Model Organisms in Aging Research
## Source files read: /research/celegans_review.md, mouse_review.md, killifish_review.md, yeast_review.md
## Session status: COMPLETE — all four reviews read, notes synthesised
```

Structured sections for each organism followed, so a later session can tell what was covered as well as what was found.

**Turn 8 (ctx 171,935).** The final answer arrived. Peak and final context were both 171,935 tokens, with 0 context events.

Saving the notes removed nothing from the window: the context grew from 168,218 to 171,354 tokens across the `create` call. Memory pays off in a later session, while compaction and tool-result clearing are the strategies that act on the current context.